# Computer Use: What It Is and What It Collects

Computer use is a beta feature included in Anthropic's new Claude models. It lets developers direct Claude to use a computer the way a person does. Four activities make up that way of working: interpreting the content on the screen, moving a cursor, clicking, and inputting text.

## How Claude interprets the interface

A person operating a computer looks at the display before acting on it. With computer use, screenshots play that role for Claude. They are taken from the computer's display, and Claude uses them both to interpret the interface and to interact with it.

## The data involved

When a user prompts it, computer use processes and collects three kinds of data:

- screenshots from the computer's display
- the user's Inputs, meaning what the user submits to Claude
- the user's Outputs, meaning what Claude returns in response

Collection from the interface ends there. Anthropic will not collect any additional data from users' computer interface.

## Who can use it

Two conditions govern access to the beta. First, computer use is currently available only to Anthropic's commercial customers using the Anthropic API. Second, a developer must build and enable it. An end user therefore encounters computer use through something that a developer has built on the Anthropic API for a commercial customer.